The weekly suggestion message is a direct message that the Claude Slack app, part of Claude Tag, sends about once a week to the person who connected the workspace. It proposes public channels to add Claude to. The recipient can stop the suggestions from any of those messages. Claude chooses what to suggest from public channel names, topics and purposes, and from public-channel search. It does not join a channel in order to evaluate it.